Spend limits in the Claude Console (`platform.claude.com/spending/spend-limits`) serves two purposes for an organization on Claude Models on Google Cloud (Anthropic managed): showing the usage tier's cap and setting limits below it. Before the organization enters a value, **Monthly spend limit** displays the tier's cap. If the tier has no cap, it reads **No limit set**. Any limit requires one or more recipients for spend limit emails, and the Claude Console asks for a recipient when none has been added.